The science reference of the `k12-lesson-plan-creation` skill (`references/science.md` in Anthropic's anthropics/k12-teacher-skills repository) opens with a "Clarify" step. It tells Claude to assess four things from all available conversation signals before asking the teacher anything: the teacher's state, whether the teacher uses the OpenSciEd curriculum, the grade band, and the standard and phenomenon context of the lesson.